**Code walkthrough: turning pilot measurements into an estimate (Python)**

A forecast for a full eval run of a Claude-powered app has three parts: tokens per case, dollars per full run and wall-clock time per full run. This standard-library Python function derives all three from a pilot, a trial run of M cases.

```python
from statistics import median

def estimate(tokens, dollars, pilot_minutes, n_cases, reps):
    m = len(tokens)
    return {
        "tokens_per_case": (min(tokens), median(tokens), max(tokens)),
        "cost_per_case": (min(dollars), median(dollars), max(dollars)),
        "full_run": n_cases * reps * median(dollars),
        "full_run_range": (n_cases * reps * min(dollars),
                           n_cases * reps * max(dollars)),
        "minutes": pilot_minutes * (n_cases / m),
    }
```

`tokens` holds one measured total per pilot case, taken from that row's `usage`. A total is input plus output, and when a model does the grading (a judge), it includes the judge's input and output as well. The function returns `min / median / max`, because a lone mean conceals how far cases differ.

`dollars` holds each case's tokens multiplied by the per-token prices of the app's provider. Its median is C, the cost per case, and the full-run line computes `N cases × R reps × C`, where R is the number of repetitions per case.

`pilot_minutes` must come from timing the pilot from start to finish. The last line scales that measurement by N/M; a guessed duration has no place here.

Present the result with its arithmetic visible so that a reader can inspect the assumptions. State M, the median input and output tokens with their range, the model's $/MTok prices for input and output, C with its low and high values, the total with its range, and the expected minutes.